Plugins can bring along MCP servers, files and other software that Anthropic does not control, and Anthropic says it cannot confirm that these will behave as intended or stay unchanged. Users are therefore asked to trust a plugin before they install it, update it or use it, and to consult the plugin's homepage for more information. This caution appears in the README of the anthropics/claude-plugins-official repository.